**The three-round stall**

A three-round stall is a feature whose eval score has stayed flat across three rounds of hill-climbing on a Claude-powered app. It signals that the cause may lie outside the content being edited. The failure could belong to the grader, to the harness or to something structural. Those possibilities are examined first, and only afterward does adding more content for the feature come back into consideration.